A deployment script at a bakery-equipment supplier sends a quick "hello" request to any workspace the moment it exists. The developer is about to add a new workspace for an internal parts-manual assistant.

That automatic ping should be held back when the workspace is meant for Enterprise Frontier Safeguards (EFS, in beta) on Claude Models on Google Cloud (Anthropic managed). A workspace created for EFS gets no requests until the setup check, which is the third and last part of setup. Before it, the admin selects the **Enterprise Frontier Safeguards** card, picks the bucket under both storage settings, selects a key if the company uses its own, and saves. Only at the setup check do requests begin, and they start as test requests with no sensitive data.